The `/claim-chart` skill in Anthropic's litigation-legal plugin attaches legal authority to several of the disputed patent claim terms that it has Claude flag. For terms with prosecution history, it cites *Phillips v. AWH Corp.*, 415 F.3d 1303 (Fed. Cir. 2005) and *Festo* estoppel. For relative terms such as "substantially" or "about", it notes definiteness risk under *Nautilus, Inc. v. Biosig Instruments, Inc.*, 572 U.S. 898 (2014). For computer-implemented terms, it points to Alice / §101 exposure for invalidity.